Managed Agents sessions on Claude Platform (beta) keep state, and this determines how long their transcripts last. A session is what a developer starts in order to run tasks with an agent, and its transcript persists until that developer deletes it. Claude Managed Agents is not eligible for zero data retention (ZDR). One case is excepted from that ineligibility: self-hosted Managed Agents under Legacy ZDR.